**Q: I saw that Claude's web fetch tool is ZDR eligible, so I'm marking it as HIPAA eligible too. Same thing, right?**

No, those are two separate statuses, and web fetch has only one of them. For `/v1/messages` requests that use the `web_fetch` tool, the statuses are:

| Item | Status |
| --- | --- |
| Zero data retention (ZDR) | Eligible, with restrictions for Covered Models |
| HIPAA | Not eligible |

Correct your notes to show web fetch, the Claude Platform tool that retrieves webpages and PDF documents, as not HIPAA eligible. The ZDR entry also needs a condition attached: `web_fetch_20260209` and later versions are not eligible for Legacy ZDR or EFS ZDR by default, because they use dynamic filtering.